Standard data retention and Enterprise Frontier Safeguards ZDR are two arrangements under which an organization can call Claude Opus 5.6, a model that requires 30-day data retention unless the organization is eligible for zero data retention (ZDR). With standard data retention, nothing changes on the retention side. With Enterprise Frontier Safeguards ZDR, the organization can use Claude Opus 5.6 under that same arrangement. Any other ZDR arrangement counts as Legacy ZDR, and it needs an eligibility check before traffic moves.